**My schema validator rejects spend limit amounts: expected number, got string**

*Did the Claude Enterprise API change, or is my schema wrong?*

Fix the schema. Every monetary value in the Spend Limits API is a string, expressed in minor units of the organization's billing currency. For USD that means cents, so `"50000"` is $500.00.

For display, parse the string as a decimal and divide by 100. Avoid binary floating-point for large values. In Python, the standard `decimal` module does the job:

```python
from decimal import Decimal

dollars = Decimal("50000") / 100
print(f"${dollars:.2f}")  # $500.00
```

While editing the schema, allow `amount` to be `null`, and allow a fractional part in `period_to_date_spend`, which can look like `"41280.125"`.